`/ship` is the Claude Code command that opens a pull request, has Claude review the change, and then keeps Claude working on that pull request from your session, which is called a watch. In a GitHub fork, the order changes: first push the branch and open the pull request yourself, and only then run `/ship`. The watch has one more requirement in this case. Your checkout needs a remote for the repository that the pull request goes to.